**Asking Claude about appeals and donors**

"Summarize new donors from last week." is the kind of request a nonprofit might type to Claude about its supporters. A team could also ask "Who are our top recurring donors this year?" or, for a fundraising total, "How much did we raise in our spring appeal?" All three are examples offered in the Claude marketplace listing for the Givebutter app, which answers them from the connected Givebutter fundraising account.